Why should a team move a heavy workload slowly from Claude Sonnet 5.5 to Claude Sonnet 5.6 when the two share their Claude API limits? The shared part covers per-minute requests, input tokens and output tokens, together with any limit increase or workspace rate limit. Growth in an organization's token usage is capped separately for each individual model, and a sharp increase can produce 429 errors. That per-model cap on growth is the ramp limit.